**Q: My understanding is that an adverse event's expectedness rests on what has already been seen with the intervention, not on what its mechanism predicts. Does the protocol template in the anthropics/healthcare clinical-trial-protocol skill agree?**

Yes. The template in Anthropic's anthropics/healthcare repository states that expectedness is assessed "based on the awareness of AEs previously observed, not on the basis of what might be anticipated from the properties of the study intervention." AEs here means adverse events. The template also instructs the protocol writer to identify where the reference safety information used for that judgment comes from, and gives the Investigator's Brochure (IB) and approved labeling as examples.